A ski-conditions app needs answers that draw on the web and appear on screen as they are written. Its developer would like to read working Swift code that does both before touching his own project, and he has a Mac running macOS 27.

The repository for Claude for Foundation Models, `anthropics/ClaudeForFoundationModels` on GitHub, includes such a program at `Examples/ClaudeExample`. It is a complete, runnable command-line target built on the beta package that connects Claude to Apple's Foundation Models framework. It streams one chat turn to the terminal. Adding the `--search` flag enables server-side web search for that turn, which is the second behavior he wants to see.

The example requires a macOS 27 host, and macOS 27 is in beta. His Mac qualifies, but a teammate's Mac on an earlier release does not.